**Q: A friend wrote most of the plugin I want to list in an Anthropic directory. Does it matter who holds the rights?**

It matters, because you vouch for those rights yourself. Under the Anthropic Software Directory Terms, the act of submitting a plugin (or an MCP server, Skill folder, app, or other software) to an Anthropic directory means you represent and warrant two things relevant here. First, you have all the rights needed to provide the plugin to users and to grant Anthropic the rights set out in the terms, and you will maintain those rights going forward. Second, any information you give Anthropic will be accurate and up-to-date. Make sure your friend's contribution leaves you able to make the first promise truthfully before you submit.